# Support thread: `400` when creating a credential from Go

**Question.** We run a self-hosted Claude Managed Agents server with Docker Compose. Our Go service tries to create an environment variable credential for `api.github.com` and gets a `400`. The hosted guides say that these credentials aren't supported with self-hosted sandboxes. Is that the cause?

**Answer.** No. That statement describes the hosted service. Your own server supports environment variable credentials, which leave only a placeholder in the sandbox, provided that the egress gateway (`cma-egress`) is turned on. You create them as the "Add a credential" guide shows, but the server adds rules and rejects a violation with a `400` that names the field. Check these two rules, using the Go names:

1. `Networking` (`networking` in JSON) has to be of type `limited`. Each host in `AllowedHosts` (`allowed_hosts`) has to appear in the server's `egress.allowed_hostnames` list.
2. `InjectionLocation` (`injection_location`) can't be omitted, and in JSON it has to be `{"header": true}`. The gateway puts the secret in a request header only, never in a URL or a body.

C# uses the same three capitalized names as Go. Java and PHP call the last two `allowedHosts` and `injectionLocation`.

**Follow-up.** The error names the hosts field. We added `api.github.com` to the server's list a few minutes ago.

**Answer.** Editing the list isn't enough, because the change has to be applied. On Docker Compose, run:

```bash
docker compose up -d
```

A Kubernetes deployment follows the "Apply a change to the settings file" steps instead. Then send the create request again. The server has further rules beyond these two, so read the field name in any new `400`.